**Files in a Claude Project only get pulled in when they're relevant, same as Skills. True?**

Not according to Anthropic's "Skills explained" guide (March 5, 2026), which separates the two on this point. Claude Projects provide static reference material that is always loaded within the project, and they suit background knowledge and context that should inform all conversations about a specific initiative. Skills, which are folders of instructions, scripts and resources, provide procedural knowledge and executable code that activate only when relevant. Because Skills load on demand, the guide says that they save your context window. Its comparison table describes Project loading as "Always in project" and Skill loading as "Dynamically, as needed."